**My Zoom Team Chat integration keeps failing, and I suspect it's because I got a bot token but I'm posting to the user messages endpoint. Is that a likely cause?**

Yes, that mismatch is the first thing to check. The Team Chat API Selection Guide in the Zoom Plugin, from Anthropic's knowledge-work-plugins repository, says that most implementation issues come from mixing user-type auth with bot-type endpoints, or the opposite. Zoom Team Chat has two integration types: user type pairs User OAuth with `/v2/chat/users/...`, and bot type pairs Client Credentials with `/v2/im/chat/messages`. A bot token obtained through Client Credentials belongs with `/v2/im/chat/messages`. If you want to keep posting to `/v2/chat/users/...`, switch to a token obtained through User OAuth.